Reading the comments on a Zoom task takes `GET /tasks/items/{taskId}/comments`, the operation with the OpenAPI ID `GetAV1TasksComment`. Posting a new one takes `POST /tasks/items/{taskId}/comments`, known as `addComment`. Deleting a comment needs its ID as well as the task's, in `DELETE /tasks/items/{taskId}/comments/{commentId}`, known as `DeleteTaskComment`. These make up the Comment tag of the Zoom Tasks API, as listed by the partner-built Zoom plugin for Claude.